**Quick check: our workspace on Claude Platform just went live with EFS, but most of its calls go to models with no retention requirement. Are those calls left out?**

No, they're included. Enterprise Frontier Safeguards (EFS), the beta Zero Data Retention arrangement for eligible organizations using Claude's most capable models, is scoped to the workspace on Claude Platform. From the moment it takes effect there, every request to every model in that workspace falls under it, whether or not the model requires data retention.

One boundary remains: EFS covers Messages API requests, not data that platform features store for their own use, such as code execution containers, Files API uploads, Batch API results, and Claude Managed Agents sessions.